Overnight, a solar-installation quoting tool pushes work through batches, and by day it sometimes moves a conversation from `claude-opus-5-6` to `claude-sonnet-5-6`. Nothing fails, but the owner wonders whether Claude's earlier reasoning still reaches the model.

On the Claude API, reasoning can vanish with no error in five ways:

- `prefix_mismatch_behavior: "drop_block"`, which drops thinking blocks that fail the prefix check;
- a batch item;
- a model switch;
- a move to another account;
- code that sends no thinking back.

Sending the beta header `anthropic-beta: thinking-binding-controls-2026-08-01` makes the first four leave an entry, so his batches and model switches become visible in logs. An `input_transformations` entry gives a reason such as `prefix_binding_mismatch`, `model_binding_mismatch` or `organization_binding_mismatch`. The fifth case leaves no entry. For that one, he inspects his outgoing requests and confirms they hold `thinking` blocks.